**Collapsing in-progress calls into finished ones**

A legal research tool has conversations in which Claude launched slow case searches, got a "still searching" reply, and received findings later. The developer now has to continue one conversation on a model that can't handle that pattern.

In the Claude Messages API these are async tool calls, and they can be turned into ordinary calls that each have one final result. The conversion begins with two steps:

1. End each running call. Either wait for its final result or end the call yourself.
2. In `messages`, replace each async call's first result with one final result containing the output Claude should keep. Leave out any text saying that the call is running.

For a case search, the "still searching" result becomes the list of cases found. The call's late results are removed from `messages` afterward. If an error's fix names a single call, the steps apply to that call alone.